**Are certified queries and live sharing in Claude Data still in beta?**

No. Anthropic's Claude changelog announced that both features in Claude Data have moved out of beta and are generally available. Certified queries are the official queries that an organization's data team has approved and certified, so that new dashboards can reuse them. Live sharing lets people in your organization who open a dashboard you have shared see results from your connections, even without access to the data source behind it. The changelog lists the two features as available on Claude's Team and Enterprise plans.